**If a feature shows up as supported on Claude Models on Google Cloud (Anthropic managed), it works with any Claude model I pick, right?**

Don't assume that. Being available on Claude Models on Google Cloud (Anthropic managed) and being supported by a given model are two separate questions. The offering's feature lists answer the first. For the second, open the feature's own page and read its **Availability** section, which shows the models that support it. Fast mode is an example: it is available on the offering, and its page tells you which models it works with. A third case is a feature that appears neither in the supported lists nor under "Features not supported". Ask your Anthropic account representative whether that feature is available.